Request first, workspace second, platform fallback last: that order settles the inference geography for a call to Claude Platform on AWS. The fallback is `global`, used only when nothing else is specified. The workspace step is `default_inference_geo`, one of two workspace-level controls available on this platform along with `allowed_inference_geos`. The request step, which is used whenever it's present and is supported on Claude 4.6 and later models, is the `inference_geo` parameter.